One worker in a museum's audio-guide pipeline writes exhibit scripts with the Claude API. Its sidecar, spiffe-helper, fetches SPIRE identity tokens (JWT-SVIDs) for the audience `https://api.anthropic.com`. The developer needs Anthropic to recognize that worker and let it act as a particular service account.

In Workload Identity Federation, a federation rule does this mapping. It checks two claims: `sub`, which holds the worker's SPIFFE ID, and `aud`, which must be the audience spiffe-helper was configured to request.

```json
{
  "name": "spire-inference-worker",
  "issuer_id": "fdis_...",
  "match": {
    "subject_prefix": "spiffe://prod.example.com/ns/inference/sa/worker",
    "audience": "https://api.anthropic.com"
  },
  "target": {
    "type": "service_account",
    "service_account_id": "svac_..."
  },
  "workspace_id": "wrkspc_...",
  "oauth_scope": "workspace:developer",
  "token_lifetime_seconds": 600
}
```

`issuer_id` points to the registered federation issuer and `target` names the service account. These values can be entered in the Claude Console wizard or sent to the Admin API.